**Irreversible loss of a Slack workspace's Claude data**

Sessions and transcripts (members' direct-message conversations with Claude included), channel, workspace and direct-message memory, channel routines and the artifacts published from them, scopes with their instructions and bundle bindings, and the links between Slack and Claude accounts can all be erased by one admin action. Anthropic begins deleting them at confirmation and finishes in the background, with no undo. The action is disconnecting the workspace from Claude Tag with **Disconnect**.